# Decision guide: running self-hosted Claude Managed Agents outside GKE

The Helm charts for self-hosted Claude Managed Agents work on clusters other than Google Kubernetes Engine. You name the kind of cluster with `platform` in `cma-values.yaml`, the values file for the sandbox chart. Sandboxes are the pods that run an agent's shell and file tools.

| Your cluster | `platform` | What the cluster must provide |
| --- | --- | --- |
| Amazon EKS | `eks` | A node group where gVisor's `runsc` is a containerd handler named `runsc` |
| Azure Kubernetes Service (AKS) | `aks` | A node pool with Pod Sandboxing |
| Anything else | `generic` | A RuntimeClass for gVisor or another sandboxed runtime |

Each of the three also requires the upstream Agent Sandbox controller, including its extensions, plus a network plugin that enforces NetworkPolicy.

**EKS.** The chart registers the `gvisor` RuntimeClass against your handler. You label the nodes `cma.anthropic.com/sandbox-node=true` and taint them `cma.anthropic.com/sandbox-node=true:NoSchedule`.

**AKS.** The pool takes that same label and taint. Set `aks.networkPolicy` to your policy engine: `cilium`, `calico` or `azure`. The engine limits your choice of `egress.mode`, which governs what sandboxes can reach. Only `cilium` supports `closed` and `gateway`, and those modes also need LocalDNS off and extra setup described in the release archive's documentation. With `calico` or `azure`, stay on `publicInternet`. Test the chart on the cluster before agents do real work.

**Generic.** Write the RuntimeClass name in `runtimeClass.name`.

**Nodes without gVisor or Kata.** On any of these three platforms, `runc` is a fallback. It gives weaker isolation, since sandboxes share the kernel of their node.

Complete values files for each cluster kind are in the archive under `kubernetes/chart/examples/`. The EKS one removes a session's files after 7 idle days.